`permission_policy` is the permission policy for tool execution in the Anthropic Terraform provider's `anthropic_beta_bedrock_agent` data source, which represents a Managed Agents agent on Amazon Bedrock. The `web_search` and `write` configs under `tools.agent_toolset_20260401.configs` each include this block. In both places it has the same three read-only nested attributes: `always_allow`, `always_ask` and `auto`.

```text
tools.agent_toolset_20260401.configs.web_search.permission_policy
  always_allow, always_ask, auto
tools.agent_toolset_20260401.configs.write.permission_policy
  always_allow, always_ask, auto
```